**Two layers compared: the Claude Agent SDK and Cresta Conductor**

Cresta's agent builder, Conductor, divides its work between Anthropic's Claude Agent SDK and a layer that Cresta built for customer experience (CX).

| | Claude Agent SDK | Conductor |
|---|---|---|
| Position | Beneath Conductor | On top of the SDK |
| Role | General-purpose execution harness | CX-specific control plane for agent development |
| Work | Gathers context, calls tools, writes and runs code, adapts based on results | Adds Cresta's CX workflows, tools, and domain context; governs each agent run through policy, observability, verification, and feedback-driven improvement |

The lower layer was familiar to Cresta's engineers. Renjie Li, Engineering Lead for Cresta Conductor, said the team had used Claude Code internally as a dev tool because it was very effective at the software development side of building an agent, and that the SDK offered the same agentic development harness programmatically. Of the upper layer, Li said: "With Conductor, we've connected it with Cresta's deep conversation intelligence, CX expertise, evaluations, and runtime to give users the agent-building experience we wish we'd had from day one."

Cresta assessed the SDK against what Conductor had to do, which meant tasks with multiple steps, substantial context, and repeated tool use. The review also covered data privacy, tenant architecture, organization-level key distribution, controls, and observability across the implementation.

Xiangru Chen, VP of Engineering at Cresta, gave the reasoning for the split: "Anthropic gives us a strong, general-purpose foundation for agentic software development. That lets us put our engineering investment where Cresta creates the most durable customer value."